Nadia's chat application signs in to most partners' tool servers without trouble. With one partner it gives up early: her code requests a single settings URL on the partner's login service, finds nothing, and reports that sign-in is unsupported.

One attempt is too few under the Model Context Protocol (MCP) specification 2026-07-28. MCP clients MUST attempt multiple well-known endpoints when discovering authorization server metadata. There are two reasons. Issuer URLs, which identify authorization servers, come in different formats, with or without a path component. Clients also need to interoperate with both OAuth 2.0 Authorization Server Metadata and OpenID Connect Discovery 1.0.

Nadia should replace the single request with an ordered list. Her client tries the `oauth-authorization-server` address first and then the `openid-configuration` address, with three candidates when the issuer has a path and two when it has none. The approach rests on RFC 8414 Sections 3.1 and 5.